**`status.type` values to record before a restore**

`status.type` on an agent tells an administrator which pauses to record before restoring a self-hosted Claude Managed Agents database. The values to note are `pausing` and `paused`, read from every page of this call on your server:

```
GET /v1/agents?include_archived=true
```

On Kubernetes, repeat the read right before stopping the servers. When no server is running, start the new release's servers (servers only) to make the call. Should they fail to start, postpone the read until after the restore.